The solo developer behind a plant-care reminder app installed the `ant` CLI only to run one Admin API task on her Claude organization. She signed in under a profile called `admin` with the `org:admin` scope, finished, and now wants her machine back to normal.

That sign-in made `admin` the CLI's active profile, and the right cleanup depends on what other profiles exist. Someone with another profile switches back to whichever was active before, for example:

```bash
ant profile activate default
```

She has no other profile, so she runs this to keep `admin` from staying active:

```bash
ant auth logout --all
```

The command revokes the tokens on the server and removes every profile and credential. Her environment changes affected only the shell where she made them. She can close it, or unset `ANTHROPIC_AUTH_TOKEN` and set `ANTHROPIC_API_KEY` again if she uses it.